**Q: Claude Sonnet 5.5 skips reasoning on questions I consider tricky. Should I bring back `budget_tokens` to force it?**

That won't work. `budget_tokens` belongs to the `"enabled"` type, which is deprecated extended thinking, and Claude Sonnet 5.5 returns a 400 error for it. The model uses adaptive thinking by default, where Claude determines whether and how much to think.

To get more frequent or deeper thinking in the Claude API, take two steps in order. First raise effort at `output_config.effort`:

```json
"output_config": {"effort": "high"}
```

Then steer thinking from the prompt. Effort sets how much work goes into the whole response, and response times grow when Claude thinks. Make sure `max_tokens` has room, since thinking and text share that limit.